Four rate-limit headers accompany every Zoom API response, according to the Zoom Plugin's rate-limits reference. `X-RateLimit-Category` is Light, Medium, Heavy or Resource-intensive. `X-RateLimit-Type` is `QPS` (per-second) or `Daily-limit`. `X-RateLimit-Limit` is the maximum number of requests in the current window, and `X-RateLimit-Remaining` is how many are left in it. The reference gives this example of a normal response:

```
X-RateLimit-Category: Medium
X-RateLimit-Type: QPS
X-RateLimit-Limit: 60
X-RateLimit-Remaining: 55
```